**Working through auto mode fixes behind a gateway**

Debugging Claude Code auto mode's server-side checks on an LLM gateway proceeds change by change. Whether the operator removes an environment variable or starts passing a field through, the follow-up is the same: restart Claude Code and repeat the test. The work also has a deadline. Problems that turn up need to be resolved before Claude Code's own classifier requests come to an end, which happens on February 16, 2027.